**Q: I heard /vendor-ai-review never replaces a full clause, no matter how bad the vendor's drafting is. True?**

Not quite. The `/vendor-ai-review` skill in Anthropic's ai-governance-legal plugin (claude-for-legal repository) prefers the smallest possible edit, but it allows a whole-clause replacement in one case: when the counterparty's version is so far from your position that surgical edits would be harder to read than a fresh draft. When that happens, the transmittal, the note that goes with the redline, should say so. The skill offers this sample wording: "We've replaced §8.2 rather than marking it up because the changes were extensive. Happy to walk you through the delta."